A trainee on a nonprofit's operations team is building a table of every place a Claude setting in Slack can come from, with a column for the identifier each place carries. Some rows stay blank, and she worries that she has missed something.

The blanks are correct. In the Anthropic Terraform provider, which is in public beta, the `anthropic_beta_claude_tag_slack_workspace` resource has a `sources` schema that reports the settings level behind each setting. The `slack_default` level under `enabled`, `environment_id` and `guest_policy` lists no nested attributes. The `default` level under `environment_id` and `guest_policy` lists none either.

The channel and workspace levels do carry identifiers. `slack_channel` has `slack_channel_id`, starting with `slch_`, `slack_workspace` has `slack_workspace_id`, starting with `slws_`, and `slack_grid_channel` has a `slack` block holding Slack's own identifiers. Her identifier column stays empty for `default` and `slack_default`.